**Start from the models your application calls**

List every Claude model your application sends requests to. If none of them has preserved thinking, there is no work to do on how you return thinking blocks. If one does, as Claude Opus 5.5 and Claude Haiku 5.5 do, then each request that carries Claude's earlier thinking blocks back to it is examined: `system`, `tools`, and the earlier messages are compared with what preceded those blocks originally. That per-request examination is the prefix check.